**How do I wire the Claude Managed Agents session tool runner and my event loop together in Go so they finish together?**

Share one cancellable context. Derive it with `context.WithCancel`, run your loop in a goroutine that defers the cancel function, and give the same context to the runner, the Go SDK's beta helper that executes allowed custom tool calls:

```go
runCtx, stop := context.WithCancel(ctx)
go func() {
    defer stop()
    followSession(runCtx)
}()

runner := client.Beta.Sessions.Events.NewToolRunner(runCtx, session.ID, anthropic.SessionToolRunnerOptions{
    Tools: []anthropic.BetaTool{runTests},
})
defer runner.Close()
```

`followSession` is not an SDK function. It is your own event loop, which sends the user message, reads the stream and answers permission requests. `runTests` is your custom tool. When `followSession` returns, the deferred `stop()` cancels `runCtx` and the runner stops.